An ML engineer comparing the published costs of chart reading with and without close-ups wonders whether the comparison was even-handed, and whether her own client could come in lower.

The figures concern the Claude Cookbook zoom tool, which crops a region Claude asks for and returns it magnified. Costs were measured on 2026-07-19 for claude-fable-5 and claude-sonnet-5, on a 30-question sample from the Chartography benchmark at public API prices.

The two conditions differed in caching. The zoom runs used prompt caching. The no-tool runs were single uncached calls, since caching does not apply to one-shot requests. The zoom loop's wrap-up call also misses the cache, so an optimized client runs slightly cheaper than the reported zoom figures.

To reproduce the comparison, she should use prompt caching for the zoom loop and run the no-tool baseline as single uncached calls.